**Decision guide: spend limit, rate limit or email alert for a Claude Platform workspace**

Workspaces separate an organization's Claude API usage by project, team or environment. You can give each one custom limits so that it does not overuse resources and so that capacity is distributed fairly. These limits only restrict: none of them takes a workspace beyond what the organization is allowed.

**To cap what a workspace costs in a month, use a spend limit.** Go to `platform.claude.com/spending/spend-limits` in the Claude Console. Choose the workspace under **Workspace limits**, then click **Set limit** or **Adjust limit** beside **Monthly spend limit**.

**To hear when spending reaches a certain amount, add an email alert.** On the same page, click **Add notification** or **Edit** beside **Email notifications** and choose the amount. This option is for organizations that Anthropic bills directly.

**To control throughput, use a rate limit.** You can restrict requests per minute, input tokens per minute or output tokens per minute. At `platform.claude.com/spending/rate-limits`, select the workspace from the **Workspace** dropdown menu and click **Edit** next to a model.

**If the target is the default workspace, check two exceptions first.** Spend limits don't exist for it on Claude Platform on AWS or on Claude Models on Google Cloud (Anthropic managed). Where you can set one, it might fail to count or stop Claude Console usage such as playground, Claude Managed Agents sessions, and Claude Code or Claude Desktop usage by a member who signed in with a Claude Console account and uses the default workspace. The organization's spend limit does cover that usage.